**Awaiting a promise in the prompt generator (TypeScript)**

A promise awaited inside the prompt generator holds back the next message in a TypeScript Claude Agent SDK session. The `for await` loop over `query()` resolves it when the result message arrives, so Claude answers each message in its own response.

```typescript
import { query, type SDKUserMessage } from "@anthropic-ai/claude-agent-sdk";

let firstResponseDone!: () => void;
const firstResponseFinished = new Promise<void>((resolve) => {
  firstResponseDone = resolve;
});

async function* messages(): AsyncGenerator<SDKUserMessage> {
  yield {
    type: "user",
    message: { role: "user", content: "Explain what a message queue does." },
    parent_tool_use_id: null,
  };
  await firstResponseFinished;
  yield {
    type: "user",
    message: { role: "user", content: "Give one example." },
    parent_tool_use_id: null,
  };
}

for await (const message of query({ prompt: messages() })) {
  if (message.type === "result") {
    firstResponseDone();
  }
}
```